"Leave creative space" is a guideline in canvas-design, the visual art skill in Anthropic's anthropics/skills repository. It governs how Claude writes the design philosophy, the aesthetic movement that is later turned into artwork. The writing should remain specific about the aesthetic direction while staying concise enough that the next Claude, the one that expresses the philosophy visually, has room for interpretive choices at a very high level of craftsmanship.